# Troubleshooting: an MCP server refuses a token that works elsewhere

**Applies to:** Model Context Protocol (MCP) clients and servers that use authorization, specification version 2026-07-28.

**Symptom.** An MCP client holds an access token that another service accepts, yet the MCP server rejects it.

**Likely cause.** The token was issued for a different resource. Refusing it is correct, because MCP servers MUST accept only tokens meant specifically for them. A server MUST reject a token that leaves it out of the audience claim (the claim identifying whom the token is for), or otherwise verify that it is the token's intended recipient.

**Fix, on the client.** Check whether the client sends the `resource` parameter in its authorization and token requests. This parameter comes from RFC 8707, Resource Indicators for OAuth 2.0, and it explicitly states the target resource for which the token is being requested. MCP clients MUST implement and use it, a requirement that aligns with the recommendation in RFC 9728 Section 7.4. Request a new token with the MCP server as the target resource. The purpose of `resource` is to bind access tokens to their intended resources so that they cannot be misused across different services. That binding takes effect when the authorization server supports the capability.

**What not to do, on the server.** Do not loosen the check so that the other service's token gets through. An MCP server that takes tokens issued for other resources gives an attacker a way to gain unauthorized access or otherwise compromise the server.